`ListWorkspaces` is an account-scoped IAM action on Claude Platform on AWS, so a statement whose resource is a single workspace ARN does not grant it. When a service account has a workspace-scoped policy and also needs to enumerate workspaces, keep the existing statement and add a separate `Allow` for this action with `Resource: "*"`:

```json
{
  "Effect": "Allow",
  "Action": "aws-external-anthropic:ListWorkspaces",
  "Resource": "*"
}
```